**Reference: the files in `./my-agent/`**

When the interview in Anthropic's launch-your-agent skill ends, its decisions about the founder's Claude Managed Agent are written to `./my-agent/`.

**Configuration.** `build-sheet.json` holds every primitive decision with its rationale. `agent.json` or `agent.yaml` is the agent config, and `environment.json` covers packages and networking. `outcome.md` is the rubric. `kickoff.json` is the payload of the `user.define_outcome` (or `user.message`) event. `deployment.json`, with the cron schedule and initial events, exists only for scheduled agents.

**Launch.** `launch.sh` and `LAUNCH.md` give the create calls in order. As objects are created, `IDS.env` collects their real IDs: `AGENT_ID`, `AGENT_VERSION`, `ENV_ID`, `SESSION_ID`, `MEMSTORE_ID`, `VAULT_ID` and `DEPLOYMENT_ID`.

**Evaluation.** The golden set of test cases lives in `evals/`. Each case has a folder containing `input.*` and either `expected.md` or a known-good artifact. The script `run-evals.sh` loops over the cases, creating and kicking off a session for each, and gathers the `outcome_evaluations[]` verdicts and usage into `evals/results-<agent-version>.json`.

**Overview.** `agent-overview.html` and `overview.css` form a static spec-sheet page that shows all primitives in use. Claude Code authors the HTML a single time after the interview, then changes only the status pill, IDs, run-log rows and verdicts. It is not a script for the founder to run, and live observation belongs to the Console.

**Version plan.** Anything that does not belong in v0, the first version, enters `NEXT-DIRECTIONS.md` the moment it comes up. It is placed in a numbered later version (v1, v2, …) with the exact mechanism and a doc link. Entries include approval-gated write actions, network allowlists, vault credentials not in hand, multiagent stages, self-hosted sandboxes and Dreams. The file is meant to read as a sequence of planned releases and not as a list of cuts.